# How to change `system` or `tools` when using the SDK thread helper

A message thread (beta) stores a Messages API conversation on the server briefly. `system` and `tools` go only in the create request that opens the thread, so once the thread has a response, the SDK thread helper refuses any turn that alters either one. The change needs a new thread, and the helper gives two routes to it. Besides sending turns, the helper has `params`, `fork`, `update` and `append`, plus streaming, a tool runner on the thread and structured output, with the same behavior in Python, TypeScript, C#, Go, Java, PHP and Ruby.

**Route A: start from the params.** Take the existing thread's `params`, set the new `system` or `tools`, and create a new helper from them.

**Route B: fork.** Use `fork` on the thread, then `update` the fork before it sends its first turn.

On both routes, the whole conversation goes out in a fresh create request.

**Check for thinking blocks before choosing.** On Claude Fable 5.2, Claude Mythos 5.2, Claude Fable 5.1, Claude Mythos 5.1, Claude Opus 5.6, Claude Opus 5.5, Claude Sonnet 5.6, Claude Sonnet 5.5 and Claude Haiku 5.5, new `system` or `tools` values invalidate the `thinking` and `redacted_thinking` blocks already in the conversation, and the create request can fail with a 400. Sending the conversation without those blocks avoids the error.

A fork keeps the blocks, so Route B can't leave them out. When they are present on one of these models, take Route A and remove every `thinking` and `redacted_thinking` block from `messages` first. The model then replies without that earlier reasoning.